The tres-report-advisor skill in the TRES Finance plugin for Claude Code has two lot-level recommendations. For tax-loss harvesting it chooses Cost Basis Stack Per Wallet (`COST_BASIS_STACK_PER_ACCOUNT`), filtered for lots with negative unrealized gains; the Unrealized Gain ($) column shows which lots are underwater. For FIFO/LIFO (first in, first out / last in, first out) verification it chooses Cost Breakdown (`COST_BREAKDOWN_RAW_TRANSACTIONS`), which shows the acquisition lot consumed in each disposal, so the lot ordering can be checked against the cost basis method.